# Code review: plugin list and turn handling in a Python Agent SDK script

A pull request for a script built on the Claude Agent SDK for Python contained this fragment:

```python
plugins = ["./my-plugin"]

async for message in query(prompt="Create a Python web server"):
    if isinstance(message, AssistantMessage):
        print(message.stop_reason)
        if message.error == "unknown":
            print("unclassified failure")
```

**Comment 1: plugin entries are dicts.** Each plugin is described by an `SdkPluginConfig`, a TypedDict with a `type` and a `path`. The `type` has to be `"local"`, since local plugins are the only kind currently supported. The `path` points to the plugin directory and may be relative or absolute. A bare string does not have that shape.

**Comment 2: the stop reason comes from another message.** On an `AssistantMessage`, `stop_reason` is usually `None`. The turn's stop reason belongs to the `ResultMessage`, the final message that also carries cost and usage.

**Comment 3: the error check is too narrow.** The `AssistantMessageError` Literal names six values: `"authentication_failed"`, `"billing_error"`, `"rate_limit"`, `"invalid_request"`, `"server_error"` and `"unknown"`. The underlying CLI can send others, `max_output_tokens` among them, and the SDK forwards them unchanged. Any unlisted string should get the same handling as `unknown`. The complete set is listed in the TypeScript SDK's `SDKAssistantMessageError` type.

The revision that was approved:

```python
plugins = [
    {"type": "local", "path": "./my-plugin"},
    {"type": "local", "path": "/absolute/path/to/plugin"},
]

SPECIFIC = {"authentication_failed", "billing_error", "rate_limit",
            "invalid_request", "server_error"}

async for message in query(prompt="Create a Python web server"):
    if isinstance(message, AssistantMessage) and message.error:
        if message.error in SPECIFIC:
            print(message.error)
        else:
            print("unclassified failure:", message.error)
    elif isinstance(message, ResultMessage):
        print(message.stop_reason)
```